**Q: Quick check: in anthropic-sdk-ruby, running rake with no task name just lists what I can run, correct?**

Correct. The CONTRIBUTING.md of anthropics/anthropic-sdk-ruby, the GitHub repository for the Anthropic SDK for Ruby, states that running `rake` by itself will show all runnable commands. The guide gives the invocation through `bundle exec`:

```bash
$ bundle exec rake
```

To carry out a particular job, you add a task name after it. The same guide uses `bundle exec rake test` for running the tests and `bundle exec rake docs:preview` for previewing the documentation.